An extra approval step makes configuring a local Model Context Protocol (MCP) server less smooth than an uninterrupted single click. That friction is accepted because it prevents potential breaches that arise when a client executes commands silently, with no user review. Weighing usability against security in this way is the rationale for mandatory consent dialogs in clients offering one-click setup, a design decision recorded in SEP-1024, the finalized proposal created on 2025-07-22.